**Q: I used to have Cowork shrink PDFs with `gs` and convert `.eps` artwork. Now Claude says it can't. What happened?**

Claude Desktop v6.6395.0 (2026-11-17) removed Ghostscript from Cowork. Without it, Claude in Cowork can no longer convert or render `.eps` and `.ps` files. It also can't run the `gs`, `ps2pdf` or `pdf2ps` commands.

Both of your jobs depended on that tool: running `gs` to shrink a PDF is one of the uses that went away, and so is converting `.eps` files. A Cowork task or prompt that tells Claude to call any of those three commands won't work from that version on.